`assessment_prompt` is a Python f-string in Anthropic's content moderation examples for the Claude API. It wraps the user's text as `<message>{message}</message>` and places `unsafe_category_str`, the category names joined one per line, between `<categories>` tags. The JSON template that Claude should follow sits between doubled braces, `{{` and `}}`.

```python
unsafe_category_str = "\n".join(unsafe_categories)

assessment_prompt = f"""
Determine whether the following message warrants moderation,
based on the unsafe categories outlined below.

Message:
<message>{message}</message>

Unsafe Categories:
<categories>
{unsafe_category_str}
</categories>

Respond with ONLY a JSON object, using the format below:
{{
"violation": <Boolean field denoting whether the message should be moderated>,
"categories": [Comma-separated list of violated categories],
"explanation": [Optional. Only include if there is a violation.]
}}
Do not include markdown formatting or code fences in your response."""
```